Per-customer isolation breaks down when a company serving Claude to end customers through Amazon Bedrock switches on retention safeguards for its entire AWS account or AWS Organization. Requests that name no linked project (a Bedrock project connected to an end customer's user profile) may then fail with status 400. Since the company attests to eligibility one end customer at a time, and each has an isolated project, Enterprise Frontier Safeguards (EFS) belongs only on the projects of the end customers who are eligible.